A clinical researcher has spent two weeks assembling a trial report and asks a colleague whether this work can be automated without losing expert control. Bluenote's AI agents, built with Claude, target this kind of task. As Anthropic's case study on Bluenote explains, regulatory submissions, clinical trial reports and quality validations are essential to bringing a treatment to market, yet they can take days or weeks of a researcher's time. Bluenote's agents automate that work by processing regulatory documents, generating technical reports with proper citations, and handling complex multi-step workflows. Three controls accompany the automation: guardrails, data traceability, and highlighted calls to action. Those highlighted calls to action mark where human experts should contribute additional context and review, which keeps the researcher involved.